Subtitles for short films stream out of a small translation tool built on the Claude API. If a stream breaks because the monthly spend cap was reached, the studio wants the queue paused. The developer tried catching the exception class for that case, and it never fired mid-stream.

An error event, the form a failure takes after a stream has begun, is not caught by a code's class. It can still carry an error code, so the handler reads that value and compares it. In Python, with the latest SDK:

```python
except anthropic.APIStatusError as e:
    if e.error_code == "enforced_spend_limit_reached":
        print("Monthly spend cap reached:", e.api_message)
    else:
        raise
```

The string is the usual value to match. Ruby compares with the symbol `:enforced_spend_limit_reached`, Go with `anthropic.ErrorCodeEnforcedSpendLimitReached`, and Rust with `ErrorCode::EnforcedSpendLimitReached`. Other codes are detected the same way, and not every event includes one.